Claude Code in the terminal can resume a Code session that began in Claude Desktop on third-party (3P) or in standard Claude Desktop, the mode where users sign in to claude.ai. All three keep their transcripts in `~/.claude/`. Once the terminal resumes such a session, it sends the earlier conversation to the provider that the terminal uses. For a session started in 3P mode, the prior exchange therefore goes to the terminal's provider.